An on-call engineer at a logistics company is tired of one vague alert, "bulk submission rejected, status 400", for a pipeline that hands Claude hundreds of shipment notes at a time. He wants separate alerts per cause.

The pipeline creates a Message Batch, a group of Messages API requests submitted together with `POST /v1/messages/batches` on the Claude API. Four endpoint-specific errors share HTTP status 400, so the status alone cannot tell them apart. The value of `error.details.error_code` in the response body can:

- `claude_code_key_creator_not_member`
- `cmek_key_disabled`
- `organization_on_hold`
- `workspace_human_review_disabled`

The last one means the request's Workspace has Human Review turned off and the operation is not available there, so the batch has to come from a Workspace with Human Review on. He can route one alert per code and keep a catch-all, since the general HTTP errors can also occur.